**Risk-Based Monitoring in the Clinical Trial Protocol Skill**

Anthropic's GitHub repository anthropics/life-sciences contains a clinical-trial-protocol skill that generates clinical trial protocols for medical devices or drugs. Its Step 4 reference file, `04-protocol-operations.md`, tells Claude to draft three neighboring parts of the protocol: Section 10.7 Clinical Monitoring at about 40 lines, Section 10.8 Quality Assurance and Quality Control at about 40 lines, and Section 10.9 Data Handling and Record Keeping at about 60 lines.

For Section 10.7, the plan may use on-site monitoring, central monitoring, or both. How intensive the monitoring is depends on the study's risk level, following the FDA guidance "Oversight of Clinical Investigations — A Risk-Based Approach to Monitoring".

Two visits are fixed by events in the study. A site initiation visit takes place before the first participant is enrolled, and a close-out visit takes place after the last participant completes the study. Between them come periodic visits, whose frequency depends on both risk and enrollment rate. The skill gives monthly or quarterly visits for high-risk studies, quarterly or semi-annual visits for moderate-risk studies, and semi-annual or annual visits for low-risk studies.

Central monitoring is done remotely. It consists of real-time review of data in the electronic case report form (eCRF), looking at quality, consistency and patterns. Statistical methods are applied to detect outliers, unusual patterns and potential fraud. The risk-based principle applies here too, since central review concentrates on key data points.